An online tutoring startup keeps its Claude Platform agent and environment definitions in a repository. A home-made script sorts the files by type, wires one definition to another and pushes them from the build pipeline. The script breaks whenever someone adds a file.

`ant apply`, a command of the Anthropic CLI (`ant`), already handles these parts. It works from files laid out per resource kind, and it infers each file's kind. Files can point to one another through path references. The command also uses a lock file named `claude-lock.json`.

For the pipeline, `ant apply` has a documented continuous integration (CI) setup. The team can rearrange its files into the layout for each kind, swap the script's wiring for path references, and follow the CI setup on the `ant apply` page at platform.claude.com.